Setting `networkPolicy.egress.enabled: true` in the values of the Claude Enterprise MCP tunnel Helm chart limits the egress, meaning the outbound traffic, of the tunnel pods. The setting depends on the Kubernetes cluster: the policy takes effect only when the cluster's network plugin enforces NetworkPolicy. With a plugin that doesn't enforce it, turning the value on places no limit on the tunnel pods.